**Q: Can I submit something short like E11 or J45 if I want to stay general? And is coding less detail ever the safe route?**

Under Anthropic's icd10-cm-skill (Claude for Healthcare plugin), the answer to both is no. The skill tells Claude never to output a bare category, because J45, F32, E11 or N20 alone are not billable codes. Every ICD-10-CM code has to be carried to its full billable length.

Dropping documented detail isn't safe either. When the note is specific, the skill requires using that detail: "acute on chronic systolic heart failure" is I50.23, not I50.9. In the skill's words, "Under-coding documented detail loses exactly as much as over-inferring."